Manual testing of a plugin copy that sits in a directory uses the command `cc --plugin-dir /path/to/hookify`, where the path points to the folder of hookify, Anthropic's plugin for building hooks out of markdown files with YAML frontmatter. The other route is the marketplace: installing the Claude Code Marketplace should cause hookify to be discovered automatically, since the plugin is part of it.